Pay attention to `effort_default` and `system_message_supported` when you bring a model newer than the server's release to self-hosted Claude Managed Agents. Both are settings of a model entry. Setting `effort_default` in any entry that you add keeps the model from possibly inheriting an earlier model's default effort level. `system_message_supported` is the one to check before you turn on `system.message` events, which are off by default for a newer model under any inference provider.